Value objects in the Anthropic PHP SDK, such as `Base64ImageSource`, can be initialized in two ways for use with the Claude API. The recommended one is the static `with` constructor, which takes named parameters in a single call. Builders are provided as well: create the object with `new`, then call a method such as `withData()` on it. In the first line below, `...` stands for further named parameters.

```php
Base64ImageSource::with(data: 'U3RhaW5sZXNzIHJvY2tz', ...)

(new Base64ImageSource())->withData('U3RhaW5sZXNzIHJvY2tz')
```